**Claude Desktop: asking where a file went**

During a file-organizing task in Claude Desktop, Claude remembers what it moved and where it put it. The user can therefore continue the conversation and ask about a particular file in the new folder structure. An approximate name is fine to offer, as in this follow-up prompt: "Where did that budget spreadsheet end up? I think it was called Q3_budget or something like that."